A finance director at a manufacturer is asked why returns on the company's AI spending have leveled off, and her first instinct is to blame the technology. Accenture's outlook in Anthropic's 2026 State of AI Agents report points elsewhere. It predicts that "2026 will separate enterprises that deployed AI agents from those that transformed around them." On return on investment (ROI), it states: "The ROI ceiling isn't set by the technology—it's set by the willingness to redistribute authority, redesign workflows, and trust intelligent systems with consequential decisions." Following Accenture's view, she would examine three organizational questions. Has authority been redistributed? Have workflows been redesigned? Are intelligent systems trusted with decisions that carry consequences? In Accenture's account, willingness on those three points sets the limit on returns.